**Q: I'm new to this plugin. Is an unsigned will the same kind of finding as an account that's titled wrong?**

They are different, and the estate-and-tax-brief skill in Anthropic's Claude for Financial Advisors plugin keeps them separate in the brief. An unsigned document is a Step 2 observation. Step 2 pulls the estate plan from the estate platform, and its per-document insights are internal to a single document. An account titled against what the plan intends is a Step 5 comparison, the step that checks accounts against the plan. The skill names these cross-system titling and beneficiary mismatches as its own job, distinct from the per-document insights.